**Worked Example: A Team Lead's Questions to Claude with Trainual Connected**

Consider a hypothetical team lead whose company keeps its information in Trainual and who has added the Trainual plugin from the Claude marketplace. The plugin's listing says that connecting Trainual to Claude gives answers grounded in how the company actually works, across Training, Operations, and Performance. Each of her questions below matches a use that the listing describes.

*First question:* "What is our policy on this, and which role is responsible for it?" The plugin lets users search processes, policies, and role responsibilities, so both halves of the question are in scope.

*Second question:* "Who has finished their training?" Seeing who has completed training is another listed use.

*Third question:* "What are the team's goals, and what does the scorecard show?" Goals and scorecards are among the items that users can pull, together with meetings and team updates.

*Fourth question:* "What feedback and growth areas can I see for the review cycle?" The listing names feedback, review cycles, and growth areas as things that users can look up.

The same limit applies to all four questions, because access follows the user's Trainual permissions. The team lead can search, pull, and look up only what her own Trainual permissions allow. A colleague who asked Claude the same four questions would be working within his own permissions instead of hers.